# Auth and request headers in the Anthropic Python SDK

The `CLAUDE.md` guide for contributors to anthropic-sdk-python treats credentials, telemetry tags and beta flags as separate concerns, each with its own mechanism.

**Credentials.** When a value could come from either a constructor argument or an environment variable, the explicit argument wins, and the variable is consulted only if the argument is `None`. A helper that uses a bearer token works through a scoped sub-client returned by `_copy_client_with_bearer_auth` instead of setting `extra_headers` on each call.

**Telemetry.** The `x-stainless-helper` header carries helper telemetry tags. Its values are produced by `helper_header("<tag>")`, and that function's `StainlessHelperHeaderValue` Literal is shared with the other SDKs. When several layers of headers must be combined, `merge_headers` does it, appending helper tags rather than overwriting them. A new tag is written in hyphenated lowercase. An existing tag is never renamed, since telemetry matches on it.

**Betas.** The `anthropic-beta` header is added at the method level. A method for a beta API includes that API's value by default and joins it with whatever the caller passes in `betas`. The caller's `extra_headers` override the result. A helper that relies on a feature behind a beta adds the value in the same way, merged with the caller's. The guide warns against opting a caller into a beta the call doesn't need, because a beta changes how the API behaves.

Bedrock adds one step: it copies `anthropic-beta` into the request body under the name `anthropic_beta`.